**`.read()` and `size_bytes` in the Files API**

`.read()` and `size_bytes` are the two names that the Claude Skills Cookbook singles out in code comments on the Files API in the Python SDK. Content returned by `client.files.download` should be obtained with `.read()` rather than `.content`. The size of a file, taken from the object that `client.files.retrieve_metadata` returns, is available as `size_bytes` rather than `size`.

```python
content = client.files.download(file_id="file_abc123...")
with open("output.xlsx", "wb") as f:
    f.write(content.read())  # Use .read() not .content

info = client.files.retrieve_metadata(file_id="file_abc123...")
print(f"Filename: {info.filename}, Size: {info.size_bytes} bytes")  # Use size_bytes not size
```